While reading a trace of a Claude Managed Agents session, a data engineer sees a grading step that keeps running after the turn above it has finished. He wonders whether his tracing backend has attached the step to the wrong parent.

The trace is correct. That step is the `anthropic.session.outcome_evaluation` span, which the Claude API emits through OpenTelemetry for Managed Agents sessions. It describes an iteration that evaluates an outcome and records a grader's result.

Its parent is always the `anthropic.session.turn` span for the turn that started the iteration, even if that turn ends before the iteration does. A child that outlasts its parent is therefore expected here. The span's kind is `INTERNAL`, and it has no children, so he won't find anything nested beneath it.